**Q: Slow PostModelSwitch hook in Claude Code. Does my next prompt wait for it forever, or is the output lost?**

Neither. A `PostModelSwitch` hook (Claude Code v2.1.251 or later) runs after the session's model changes, and its output, either plain stdout on exit 0 or `additionalContext` in JSON, normally travels to Claude with your next request. Once you submit that next prompt, the hook has five seconds to finish. If it is still running at that point, Claude Code sends the request without the hook's text. The text then goes out attached to the request after that one. In practice, a slow hook means Claude answers your first prompt on the new model without the guidance and picks it up one request later.